Who may change settings in Claude Enterprise is decided by the admin roles: Primary Owner, Owner and Admin. What members may do in Claude, from capabilities and model access to the tools Claude can use for them, falls under the user role, named User. When neither of these built-in kinds suits a need, the organization defines its own permission set holding admin or user permissions, which is the third kind: a custom role.